ScriptSense, Jumpcut's Claude-powered script tool, does more than write script coverage: it indexes all uploaded material in a centralized, searchable database. Anthropic's case study says this breaks down silos across large teams. A studio or agent working to a very specific content mandate can search the thousands of scripts their teams have collected by subgenre, setting, theme, type of character or storyline.